Three product lines at a sports-club newsletter generator each run in their own project on Amazon Bedrock's `bedrock-mantle` endpoint. The developer told the account to block models that store requests, yet one project still shows the setting it had before.

That project has its own retention mode, and on `bedrock-mantle` a mode set on a project overrides the account's mode. For a company offering zero data retention (ZDR) on Claude to its end customers, the account-wide `none` is therefore only part of the job. Go through the projects and change each one that carries its own mode.

Two cases call for a pause. A project serving Claude Fable keeps its mode, since `none` can block that model, and the Anthropic account team should be contacted. A project set up for Enterprise Frontier Safeguards needs a question to that team before any change.